A marketing coordinator tags Claude in Slack with "look into our newsletter numbers" and then finds herself reopening the thread all afternoon, unsure whether more is coming. The request took her ten seconds to type. The checking is using up her day.

What her request lacks is a definition of done, meaning a stated end condition. Claude Tag, which is Claude working in Slack, runs each task in its own thread. Starting that thread costs one sentence. Closing it costs the requester's attention, because she has to read the output, decide whether it is right, and reply. When no end condition is stated, Claude can't declare the thread finished and she can't stop checking it.

She should give every task an ending, for example:

```text
@Claude draft a summary of this month's newsletter numbers and post it here for approval.
```